A body field spelled `anthropic_beta`, with an underscore, switches on Bedrock-supported Claude beta features in an InvokeModel request. The same Amazon Bedrock offering also provides Converse as part of its API surface. Either the Bedrock SDK or `AnthropicBedrock` serves as the client, with an Amazon Bedrock API key or AWS IAM (SigV4) as the credential. Requests go to `bedrock-runtime.{region}.amazonaws.com`, the base URL of the offering known as `bedrock-runtime`.